A long-term substitute has no file or link for next week's science lesson. He knows only what the lesson is called in the OpenSciEd curriculum, and he needs easier and harder versions of it.

The `k12-lesson-differentiation` skill (anthropics/k12-teacher-skills) calls this Scenario B3: the teacher named the lesson rather than uploading or linking it. With the Learning Commons Knowledge Graph connected, Claude is told to find the source lesson using `find_curriculum_lessons` with this parameter:

```
author="OpenSciEd"
```

The call does two jobs. It retrieves lesson context, and in Scenario B3 it is also how the lesson gets identified in the first place.

Each call uses exactly one lookup mode: `ordinalName` for a curriculum position, `lessonName` for a title, or `caseIdentifierUUID` for the standard's identifier. The last mode does not apply to Scenario B3.